Uploads made through the Claude Console or the Skills API (`/v1/skills` endpoints) go unscanned, even in a Claude Enterprise organization that has enabled scanning for its custom Agent Skills. The scan reaches custom Skills uploaded in Claude Cowork and in claude.ai, and it applies once the organization turns it on. This Claude Enterprise option is called Skill content scanning.